**I'd like to test our Inference hooks policy on real traffic and exempt a few people while we tune it. I can just exclude anyone by role, yes?**

Not anyone. Exclusions exempt only members who are set to **Custom roles** and are assigned a role you have chosen. A member who doesn't meet both conditions isn't exempt.

For testing, Inference hooks give a Claude Enterprise organization two further controls. Shadow mode observes the allow or deny verdicts that your AI security server returns on live traffic without acting on them. A rollout percentage inspects a fraction of requests that you choose. With these controls, enforcement can arrive gradually and nobody has to be blocked on day one.